**Setting up and checking where telemetry goes**

Hana administers her company's Anthropic organization and scripts its setup in TypeScript. She wants the script to manage where telemetry is sent and to try out each endpoint, but her SDK, version 0.133.0, offers nothing for this.

She needs version 0.134.0 of the Anthropic TypeScript SDK, released on 2026-10-14. That release added telemetry destinations to the Admin API, the API for administering an organization, along with a telemetry destination test endpoint. Support for telemetry destinations outside beta followed in version 1.22.0 (2026-12-16).

Two other additions in 0.134.0 touch scripts like hers. Agents in Claude Managed Agents gained `execution_identity`. Spend limit lists gained the `organization_type_not_supported` error, which Hana's code for listing spend limits should be ready to handle.